Users of an insurance-claim photo sorter sometimes attach an entire camera roll at once. The Python backend packs everything into one Claude request, the call fails, and the user sees a generic apology when the app should ask for fewer pictures.

A request over the Claude API's size limit receives a 413 `request_too_large` error. On the first-party Claude API, Cloudflare returns it before the request reaches the API servers. The limit there is 128 MB for the Messages API.

The SDKs give this status its own class: `ContentTooLargeError` in Python and TypeScript, and `AnthropicContentTooLargeException` in C#. The backend can catch it and show useful advice:

```python
import anthropic

try:
    result = sort_photos(photos)  # the app's own Claude call
except anthropic.ContentTooLargeError:
    tell_user("Please send fewer photos at a time.")
```

The fix is a smaller request that fits within the endpoint's maximum.